`/etc/claude-desktop/managed-settings.json` is the file that Claude Desktop v1.17377.1 (2026-06-30) introduced for managed configuration on Linux in third-party (3P) deployments. Administrators could provision the app's settings in this root-owned file. Claude Desktop validated its contents against the same schema that it used for managed configuration on macOS and Windows, so Linux did not get a separate schema.